**Q: We call Claude through both US and EU endpoints on Google Cloud. Can one EFS bucket, placed wherever we like, cover both?**

No. For a platform offering Enterprise Frontier Safeguards (EFS, beta) on Claude models on Google Cloud (Google managed), a region is a group of endpoints. Each region you use needs its own bucket in a set location:

| Region | Endpoints it covers | Bucket location |
| --- | --- | --- |
| `us` | US multi-region | `us-west3` |
| `eu` | EU multi-region | `europe-west4` |
| `global` | Global | `us-east4` |

With the US and EU multi-region endpoints, you need one bucket in `us-west3` and another in `europe-west4`. A bucket's location can't be changed later.